**Q: What exactly runs if I choose Research Only in the clinical-trial-protocol skill (anthropics/healthcare)?**

A: Two steps run, followed by a formatted research summary. Step 0 follows `references/00-initialize-intervention.md` and collects information about the intervention, meaning the device or drug under study. Step 1 follows `references/01-research-protocols.md` and covers clinical research and FDA guidance. Before executing them, the workflow in Anthropic's skill checks for `waypoints/intervention_metadata.json`. If the file exists, Claude is told to load it and see whether steps 0 and 1 are already done, and any step marked complete is skipped with the message "✓ Step [X] already complete". If there is no metadata, the workflow starts from Step 0.